A lab data engineer had converted a batch of instrument exports into JSON and wanted to check the result against the authoritative definitions rather than against a colleague's copy. She needed to know where those definitions live.

Her files follow the Allotrope Simple Model (ASM), a JSON-based standard for representing laboratory instrument data with semantic consistency. According to the ASM schema overview, a reference file in the instrument-data-to-allotrope skill of Anthropic's bio-research plugin (GitHub repository anthropics/knowledge-work-plugins), the official ASM JSON schemas are hosted on GitLab at:

```
https://gitlab.com/allotrope-public/asm/-/tree/main/json-schemas/adm
```

The same overview says this official repository includes 65 technique schemas and recommends validating ASM output against the official schemas. It also notes that full validation requires resolving `$ref` references.